To save typing, a build engineer wrote a setup script that pipes input into `claude auth login`. It ends with:

```text
Couldn't start the local listener that receives the browser sign-in. Try again.
```

This Claude Code message means the sign-in stopped, because Claude Code couldn't open the port on `127.0.0.1` where the browser returns the result. Piping input into `claude auth login` is one example of when the sign-in stops like this.

Her first move is to run the same command again. If it stops in the same way, she has two options. Because she piped input, she can run `claude auth login` directly in a terminal, where it can accept a pasted code. She can also skip the browser and authenticate with a token or API key, set through `CLAUDE_CODE_OAUTH_TOKEN` or `ANTHROPIC_API_KEY`.